Dmitri looks after integrations for a logistics firm where staff search across apps all day. He wants to know what keeps a search assistant from sending so many requests that the connected apps start refusing them.

The source-management skill in Anthropic's Enterprise Search plugin gives Claude four preventive habits against rate limits. It should avoid unnecessary API calls by checking whether a given source is likely to have relevant results before querying it. It should use targeted queries over broad scans when possible. For digests, it should batch requests where the API supports it. Finally, under the label "cache awareness", it should avoid re-running the same query immediately if that search was just run. The first and last habits cut out unneeded or repeated calls, while batching depends on what each connected API supports.